**Why does Inventory say "Not scanned" when scanning is on?**

*Skill and plugin security scanning is enabled in our Claude Enterprise organization, yet some catalog plugins show Not scanned on the Inventory tab. Is something broken? I'm also unsure whether our MCP servers were checked.*

Nothing is broken. Your organization's scan doesn't cover plugins from Anthropic and partner catalogs, and while scanning is on, the **Inventory** tab in **Organization settings** labels them **Not scanned** to reflect that.

MCP servers aren't scanned either, so don't count them as checked because the switch is on. For skills that come from MCP servers, the Claude Code docs have a separate topic, Security scanning for MCP skills.